**Q: Can I grab leftover files from deleted sessions after the upgrade, once things calm down? We're on Kubernetes with self-hosted Claude Managed Agents 0.16.0.**

Do it before, not after. When you upgrade from 0.16.0 or earlier on Kubernetes, the upgrade can permanently delete the `/workspace` volumes of two kinds of sessions: those that were deleted, and those that were lost in a restore. A `/workspace` volume holds a session's files, so anything that exists only there can be gone for good once you switch releases.

Copy whatever you need while the old release is still running. Include sessions that disappeared because of a past restore in your search, since their volumes carry the same risk as those of sessions someone deleted on purpose.